Marcus maintains desktop software and connects from Claude Desktop to a Windows build machine over SSH. Every session tells him: "Your organization's sandbox isn't running on `<host>`. Claude Code has no sandbox for that operating system". He has been searching for a package to install.

The documented fix is a different host, not a package. In an SSH remote session, Claude Code runs on the host, and Claude Desktop 2.26454.0 or later asks it whether the sandbox from the organization's policy is turned on and running. This message corresponds to the `reason` `unsupported`, which the organization's collector also receives. It appears when the host runs Windows, for example.

To work inside the sandbox, Marcus needs a macOS or Linux host. On the Windows machine, unless his administrators refuse such sessions, the session continues and shell commands can run outside the sandbox.